The `-remaining` and `-reset` rate limit headers on Claude API responses follow fixed formats. Every token `-remaining` header, such as `anthropic-ratelimit-tokens-remaining` or `anthropic-ratelimit-input-tokens-remaining`, is rounded to the nearest thousand. Every `-reset` header, such as `anthropic-ratelimit-requests-reset` or `anthropic-ratelimit-output-tokens-reset`, holds a time in RFC 3339 format marking when that limit is fully replenished.